**Q: I can still give Opus 4.7 a fixed thinking budget with Extended Thinking, right?**

No. Claude Opus 4.7 does not support Extended Thinking with a fixed thinking budget. It offers adaptive thinking instead, which makes thinking optional at each step and lets the model decide from context when to think more. Opus 4.7 can answer simple queries quickly, skip thinking when a step doesn't benefit from it, and spend thinking tokens where they are most likely to be useful. Anthropic says that over an agentic run this can add up to faster responses. In its April 16, 2026 article, it also said adaptive thinking had improved meaningfully in this release and that Opus 4.7 is less prone to overthinking.